Two questions land on a security analyst's desk. Did one of the team's review hooks block something Claude Code produced? And did a script Claude Code ran try to reach a host the sandbox didn't allow?

Both are answered by the `safety_event` OpenTelemetry event, which applies only to Claude Code sessions on v2.1.307 through v2.1.311 that still send it.

For the first, she filters events where `category` is `"hook_review"`. These show which result or turn end a hook blocked, with `hook_event` and, for a tool call, `tool_use_id`.

For the second, she filters events where `sandbox_violation_count` is present and isn't `"0"`. These show that the sandbox's network proxy refused a connection or request from a Bash or PowerShell command. The attributes `category`, `sandbox_enabled`, and `tool_use_id` add context.